**Q: I built my tool executor expecting one call at a time from Claude. Was that a bad assumption?**

For Claude's latest models, yes. They run independent tool calls in parallel: several speculative searches during research, multiple file reads at once to build context faster, and concurrent bash commands. Watch the last case in particular, since parallel bash commands can bottleneck system performance.

The behavior is steerable through prompting. If your setup works better with calls arriving in order, add this instruction to reduce parallel execution:

```text
Execute operations sequentially with brief pauses between each step to ensure stability.
```